**`input_transformations`, the diagnosis header and the 400 text do not name your code**

`input_transformations`, the unpublished `anthropic-thinking-prefix-mismatch` header and the 400 error text are the three Claude API surfaces that report a preserved-thinking break, meaning a history edit that invalidates thinking blocks on models such as Claude Fable 5.2. None of them identifies the line of application code behind the edit. The header's `pattern` and `changed_validated` fields, when the header is present, say where in the request to look. A diff of consecutive requests shows what changed at that spot, and a scan of the code finds what wrote it.